# Bubble and Claude: Questions and Answers

**What is Bubble?**
Bubble is a no-code AI app development platform. Its Claude customer case study classifies it as a North American startup in the software industry. More than six million users have built more than seven million web and native mobile apps on it.

**What problem did Bubble want AI to solve?**
Learning a visual development language took significant time before AI, and newcomers often churned before reaching the point where things clicked. Zachary Tessler, Bubble's AI Engineering Lead, named "showing value to users faster" as the #1 business challenge the company solved.

**In what form does Bubble's AI agent build?**
The Claude-powered agent builds in Bubble's own visual development language. Users can switch between AI chat and visual editing while launching and scaling their applications.

**Do Bubble's users put Claude into their own apps?**
Yes. The case study reports builders shipping Claude-powered chatbots, content generation tools and document analysis workflows through the platform. Agency partners were creating Claude-powered templates and plugins for other Bubble users to deploy.

**Was that usage growing?**
Claude API integrations had trended upward over the year before the case study, and Q1 2026 was the strongest quarter to date.

**How quickly can a builder ship such a product?**
Theo Goldberg, Partnerships Lead at Bubble, gave this answer: "A Bubble user can connect to the Anthropic API, design a full conversational UI, and ship a Claude-powered product in hours rather than weeks." He added that the compound effect across six million builders "is what excites us most."